**Claude Desktop installers for Windows and Linux**

Claude MSIX is the Windows `.msix` package for Claude Desktop on third-party (3P), the standard app plus a managed configuration for third-party inference. It comes in x64 and arm64 builds, and both support per-machine provisioning for enterprise deployment. The x64 build is here:

```
https://claude.ai/api/desktop/win32/x64/msix/latest/redirect
```

On Linux, which is in beta, the installer is a `.deb` that is installed with `apt` from Anthropic's repository.